There are two routes to making Claude Code run a shell command of your own at a lifecycle point. You can describe the behavior you want in the CLI and ask Claude to write the hook for you. You can also edit a settings file directly, for example `~/.claude/settings.json`, creating the file first when it is missing. What you add to that file is a block named `hooks`.